**Swift app, and Claude Code handed me cURL examples. Did I misconfigure something?**

*I asked for help calling the Claude API from my Swift project. Is there a language setting I missed?*

Your setup is fine. Swift is among the languages that the `claude-api` skill doesn't support, along with Rust and C++, and for those it provides cURL/raw HTTP examples.

Language selection is automatic. The skill examines project files and loads the matching documentation: `requirements.txt` indicates Python, `tsconfig.json` indicates TypeScript, and `go.mod` indicates Go, to give three examples. In a project that uses multiple languages, Claude asks which one applies. The supported list is Python, TypeScript, C#, Go, Java, PHP, Ruby and cURL.